**Starting a built-in browser task from my phone**

*I'm often out of the office when I remember something I need looked up. My preferred browser in Claude is the built-in one. Can I kick off a browsing task from my phone or from Claude on the web?*

You can, provided the browser is ready at home base. The built-in browser comes with Claude Desktop, and for a task started from web or mobile, Claude Desktop needs to be open and online on your computer.

Before you leave your desk, check both conditions: the desktop app is running, and the computer is online. Keep it that way for as long as Claude is browsing.